`agent`, the session-creation parameter in Claude Managed Agents that names a pre-created agent, accepts three forms. A session is a stateful interaction with that agent, and the form determines the configuration it runs with:

- A string ID uses the agent's latest version.
- An object with `"type": "agent"` and an explicit integer `version` pins that version.
- An object with `"type": "agent_with_overrides"` replaces parts of the configuration for that one session only.